A language-tutoring app on Claude Sonnet 5 keeps each lesson as one ongoing conversation through the Claude API's `thread` field. The designer wants two switches mid-lesson: one to turn reasoning off for small talk, and one to show or hide the tutor's reasoning summary.

Only the second switch fits within a single message thread. The `thinking` configuration is fixed for the thread, with two exceptions: `display` and `block_binding`. The thinking type therefore has to be settled for the whole lesson.

With adaptive thinking chosen, the show-or-hide switch can alternate `display` between `"summarized"` and `"omitted"`:

```json
{"thinking": {"type": "adaptive", "display": "omitted"}}
```

`display` controls which text thinking blocks hold and leaves billing unchanged. The other adjustable field, `block_binding`, belongs to preserved thinking and requires the `thinking-binding-controls-2026-08-01` beta.